SEP-2133, titled Extensions, is a Final Standards Track proposal for the Model Context Protocol (MCP), created on 2025-01-21. Its design for extensions, which are optional additions to the specification, rests on three principles. "Start simple" means a fairly simple mechanism that lets people build and propose extensions in a structured way. "Clear governance" puts attention, for now, on how extensions are governed and less on implementation details. "Refine later" leaves the approach open to adjustment once there is more experience with extensions. The proposal is kept as a historical record, and the current MCP specification holds the authoritative requirements.